Rollout planning matters when a team repairs its prompt handling, say by moving feature flags out of the opening message. Sending the improved text to a conversation that is still running changes what its thinking blocks were produced under, and Claude API models with preserved thinking (Claude Fable 5.2 and Sonnet 5.5+, for example) treat that like any other edit. Good intent makes no difference to the comparison. With some exceptions, in-progress conversations go on using the `system`, `tools` and opening message from their last successful request.